Monday's meeting at a pet-sitting franchise app needs one sheet naming every franchisee that Anthropic is currently limiting or has cut off. The developer's draft looks franchisees up one by one.

Each franchisee has a Claude Platform user profile, the record created for an end customer, and the list call can filter those profiles. Send both filter values together:

```
enforcement_status[]=restricted
enforcement_status[]=banned
```

Both are needed because a profile with an open ban reads `banned`, while one whose open actions include no ban reads `restricted`. Together they cover every profile with an open enforcement action. Request pages until `next_page` is `null`.

A franchisee that was on last week's sheet and is missing now has two possible explanations: its profile shows no open action, or the profile was deleted. On Claude Platform on AWS, the enforcement fields don't always report actions.